About one hour is enough to work through the six lessons that Claude Academy offers on skills for Claude Code, meaning guidance written once and applied by Claude Code to matching requests. Learners should know beforehand that finishing these lessons earns no completion badge. The course with this format is called "Introduction to agent skills".